A developer moving a Zoom Phone integration off the legacy call log interfaces needs to know when they are deprecated, which endpoints and webhook events replace them, and how to stay compatible during the change. The partner-built Zoom plugin for Claude, published in the GitHub repository anthropics/knowledge-work-plugins, collects the timeline, the API and webhook migration maps and the compatibility strategy in one reference file of its phone skill, named `deprecations-and-migrations.md`.